Memory, skills, apps and connectors from the Claude app carry over to Anthropic's research-preview agent, and they are present from the very first message a user sends it. The carry-over works because the agent runs on the person's Claude account. That agent, which takes work handed off through messages, is named Claude Duet.